**Choosing a Zoom Video SDK for Windows sample by task**

Someone new to the Zoom Video SDK for Windows should begin with the smallest working session join, which is VSDK_SkeletonDemo. For a virtual camera, look at VSDK_sendRawVideo; for a virtual microphone, VSDK_sendRawAudio. Capturing YUV420 frames is shown in VSDK_getRawVideo and capturing PCM audio in VSDK_getRawAudio. Live captions appear in VSDK_TranscriptionAndTranslation, recording control in VSDK_CloudRecording, and custom commands in VSDK_CommandChannel. All eight belong to Zoom's official sample repository, github.com/zoom/videosdk-windows-rawdata-sample.